A furniture marketplace runs jobs ranging from labelling product categories to drafting long supplier analyses, and its developer wants a price sheet for choosing a model per job. Capacity doesn't separate the options: every model in the current Claude lineup has a 1M-token context window and a 128K max output on the synchronous Messages API.

Base prices per million tokens do differ:

| Model | Input | Output |
| :-- | :-- | :-- |
| Claude Fable 5.2 | $8 | $40 |
| Claude Opus 5.6 | $4 | $20 |
| Claude Sonnet 5.6 | $2 | $10 |
| Claude Haiku 5.5 | from $0.10 | from $0.50 |

Haiku's figures are starting prices. Batch API requests are 50% off these base rates, which helps for labelling that needn't be immediate, and prompt cache reads are priced as a model-specific share of the input rate.